A cloud architect's company reaches Claude through Amazon Bedrock. The finance team wants Claude in Google Sheets, and she looks in the sidebar for a place to enter the company's cloud credentials. None exists.

The Claude for Google Workspace beta requires a Claude account sign-in. It does not support third-party inference, meaning Claude served through Amazon Bedrock, Google Cloud Vertex AI, Azure AI Foundry, or an LLM gateway. Claude for Microsoft 365 supports these platforms, while the Google Workspace extension does not yet. To use the sidebar in Docs, Sheets, or Slides, the finance team needs Claude accounts on a Pro, Max, Ultra, Team, or Enterprise plan. If work must run through Bedrock, Claude for Microsoft 365 is the product that supports it.